Starting an agentic workflow from Claude by calling a Sigma agent is one option open to Sigma users. Two others are looking across the whole organization for data relevant to the work and iterating on a complex question. These three options are described in the Claude marketplace listing for the Sigma connector, the integration that connects the Claude interface to data in Sigma.